One session's files, mounted inputs and agent outputs mixed together, are what a session-scoped listing returns in Claude Managed Agents (beta). Because of that mix, code passes over the entries where `downloadable` is false. To get such a listing from TypeScript, send the beta flag `"managed-agents-2026-04-01"` in `betas` and give `client.beta.files.list` the session's ID in its `scope_id` parameter.

```typescript
const files = await client.beta.files.list({
  scope_id: session.id,
  betas: ["managed-agents-2026-04-01"],
});
const toDownload = files.data.filter((f) => f.downloadable);
```